The chief financial officer of an engineering consultancy isn't moved by login counts. He wants to know whether Claude Enterprise is making anyone's work better, and the operations lead who owns the rollout needs figures that answer that question.

Impact metrics fit this need, and the Claude Enterprise administrator guide suggests three targets. Time saved should be 3+ hours per user per week, measured with a user survey. The user satisfaction score should be 4.0 or higher out of 5.0, collected in a quarterly survey. Tasks augmented by Claude should number 5+ per week, measured by user self-report.

All three come from asking users, so the operations lead plans a survey with a question on hours saved, schedules a satisfaction survey each quarter, and asks staff to report how many tasks Claude helped with in a week.